Librarians using a grant-finding assistant see a rotating "Please wait" message that the developer wrote by hand. It says the same thing whether Claude is weighing eligibility rules or running its sixth search. The developer wants one honest line of status, without a wall of reasoning on screen.

Claude Platform offers two kinds, each for a different moment. Thinking titles give a short status line while Claude thinks, which is the stage where it works through the problem before answering. Progress updates are short notes that Claude writes between tool calls, saying what it found and what comes next. They can be shown as a status line while the reasoning stays hidden.

For this assistant, thinking titles cover the stretches when Claude is weighing which grants fit. Progress updates cover the search phase, where Claude calls one tool after another.